**Q: I list our plugins by bare name and set `metadata.pluginRoot` in `marketplace.json`. Organization sync on claude.ai (Enterprise plan) calls them an unsupported source. Why?**

Organization sync doesn't accept bare names under `metadata.pluginRoot`. On a Team or Enterprise plan, each plugin source in a synced marketplace must be of type `github`, `url`, or `git-subdir`, or else a relative path beginning with `./`. A bare name is none of those, so it's rejected as unsupported.

Write the path out in each entry of `.claude-plugin/marketplace.json`:

```json
{
  "name": "deploy-tools",
  "source": "./plugins/deploy-tools"
}
```

The leading `./` is required for a relative path. Here it points to the folder `plugins/deploy-tools` committed inside the marketplace repository.